`bulkUpdate` and `addComment` are two entries in the endpoint map of the Canopy build plan, the JIRA-like app specification in the archived repository anthropics/riv2025-long-horizon-coding-agent-demo. `bulkUpdate` is a PUT to `/issues/bulk` that takes a `BulkUpdateIssuesSchema` body and returns an array of `IssueSchema`. `addComment` is a POST to `/issues/:id/comments` that takes `CreateCommentSchema` and returns `CommentSchema`.

```typescript
bulkUpdate: { method: 'PUT', path: '/issues/bulk', body: BulkUpdateIssuesSchema, response: z.array(IssueSchema) },
addComment: { method: 'POST', path: '/issues/:id/comments', body: CreateCommentSchema, response: CommentSchema },
```